# Worked Example: Planning a Zoom Video SDK Delegate for a Windows Workshop App

A developer is building a Windows workshop app on the Zoom Video SDK. The first release needs video, screen share and chat. Breakout rooms, broadcast streaming and RTMS (Real-Time Media Streams) are planned for later. The question is what to write in the class that implements `IZoomVideoSDKDelegate`, the SDK's callback interface.

**Starting point.** The Zoom plugin's delegate methods reference advises copying its template and implementing every method, with attention on session, user, video and audio events for basic functionality. The developer copies it whole.

**First release.** The developer works through the ten callbacks that the reference ranks most important. For the session these are `onSessionJoin`, `onSessionLeave` and `onError`; for users, `onUserJoin` and `onUserLeave`; for video, `onUserVideoStatusChanged` and `onVideoCanvasSubscribeFail`, the latter handling video subscription failures. The remaining three are `onUserAudioStatusChanged` for tracking mute/unmute, `onChatNewMessageNotify` for chat messages, and `onUserShareStatusChanged` for subscribing to screen share.

**Later releases.** Callbacks for the postponed features stay as empty overrides, such as the five below. The SDK's term for a breakout room is a subsession.

```cpp
// user gains subsession manager privilege
void onSubSessionManagerHandle(IZoomVideoSDKSubSessionManager* pManager) override {}

// user gains or loses subsession participant privileges
void onSubSessionParticipantHandle(IZoomVideoSDKSubSessionParticipant* pParticipant) override {}

// broadcast streaming: a viewer's join status changes
void onStreamingJoinStatusChanged(ZoomVideoSDKStreamingJoinStatus status) override {}

// RTMS status changes
void onRealTimeMediaStreamsStatus(RealTimeMediaStreamsStatus status) override {}

// RTMS fails
void onRealTimeMediaStreamsFail(RealTimeMediaStreamsFailReason failReason) override {}
```

When breakout rooms are added, the two privilege callbacks tell the app that the user has gained the manager privilege or has gained or lost participant privileges. The RTMS pair reports status changes and failures, and the streaming callback reports changes in a viewer's join status.